**Q: I put my export on our file server, and on my new Windows PC the import says "Couldn't read that file. Choose a different zip." Is the zip corrupt?**

Check how you picked the file first. In Claude Desktop on third-party (3P) on Windows, this message can appear when you choose the file from a network path such as `\\server\share`. You have two fixes for that case: copy the file to a local folder on the new device, or choose it from a mapped network drive such as `Z:\`.

If you didn't choose the file from a network path, or you aren't on Windows, copy the file from the old device again, or make a new export.